# Three Projects Compared: Too Many, Just Right, Too Few

Anthropic's bio-research plugin includes a Parameter Fixation Strategy skill that teaches scientists how many project choices to lock in. A fixed parameter must stay, and a floating one could change. The skill's diagnostic summary rates a project by its count of fixed parameters, calling more than 2 Too Many, 1–2 Just Right, and 0 Too Few (too broad), and it notes the primary fixed parameter and why it was fixed, for instance expertise, passion or resources. Three practical examples illustrate the range.

| | GLP-1 T cell project | *Drosophila* neurobiologist | "Impactful cell engineering" |
|---|---|---|---|
| Verdict | Over-constrained | Well-constrained | Under-constrained |
| Fixed | GLP-1 delivery and T cell engineering | *Drosophila* nervous system | Nothing specific |
| Result | Poor technique-application match | Can pursue the most impactful questions as the field evolves | Paralysis from too many options |

The GLP-1 project, in which a T cell would be engineered to produce glucagon-like peptide-1, needs one parameter removed. Fixing delivery and floating the cell type lets better options emerge, while fixing the T cell and floating the payload lets better applications emerge.

The neurobiologist leaves specific questions and methods open. According to the skill, this arrangement works because the scientist has deep expertise in the system and many tools are available for it.

The cell engineering goal needs one meaningful constraint added, and the skill gives three candidates. One is to fix the CAR-T platform and look for its best applications. Another is to fix autoimmune disease and look for the best cell engineering approach. The third is to fix a specific rare disease and let methods emerge.